A graduate student in linguistics, Tomás, has interview transcripts he wants to send to Claude's platform. Afterwards he wants to see what he has stored there. He finds it odd that his notes show a single address for both jobs and suspects he copied something wrong.

His notes are correct. In the Claude Files API, uploading and listing share the path `/v1/files`, and the HTTP method decides which operation runs. A POST request uploads a file, and a GET request lists files:

```
POST /v1/files    # Upload File
GET  /v1/files    # List Files
```

Tomás sends each transcript with POST. When he wants to check what is stored, he calls the same path with GET. Neither request includes a `file_id`, because both act on the collection rather than on one particular file.